Anthropic's BAA (business associate agreement) leaves out Claude Desktop when it runs on either of two providers: Claude Platform on AWS and Claude Models on Google Cloud (Anthropic managed). Enabling HIPAA readiness does not change this, and the BAA still does not cover Claude Desktop on those providers. PHI (protected health information) must therefore be kept out of Claude Desktop sessions that use either one.